A science teacher uses a homework helper, built by a colleague on the Claude API, that answers questions from a PDF about how Earth's atmosphere formed. Students doubt it. They assume the answers come from whatever Claude absorbed in training, and they have no means of checking an answer or even seeing that it relies on the class reading.

This is the transparency problem that citations in the Claude API address. When Claude answers from a provided document without citations, users may take the answer for training knowledge, cannot verify it, and cannot tell that a specific document is behind it. Enabling citations on the document block (`"citations": {"enabled": True}` in Python) creates a clear trail from Claude's response back to the source material, so each student can follow a claim to the passage in the reading that supports it.